# Design note: pass-through as the default for a Claude Code gateway

**Context.** An LLM gateway relays requests from Claude Code to an upstream provider and relays the responses back. The design question is how much of that traffic the gateway should filter or rewrite.

**Requests.** The set of things Claude Code sends keeps growing. Releases add capabilities, and these reach the gateway as new values in the `anthropic-beta` header, as new fields in the request body, and now and then as new headers prefixed `anthropic-*` or `x-claude-code-*`. Headers and body fields are therefore open lists rather than closed ones. Toward an Anthropic-format upstream, the gateway passes `anthropic-*` request headers and body fields along unchanged. The alternative, allowlisting what is visible today, was rejected because a gateway pinned to an observed list removes the next capability's header or field and breaks it on the release where it first ships.

**Exception.** Pure pass-through doesn't apply when the upstream is not Anthropic. For Amazon Bedrock or Google Cloud's Agent Platform, the schemas differ, and bridging them is the gateway's job.

**Responses.** Claude Code uses `content-type`, `retry-after`, `x-should-retry` and `anthropic-ratelimit-unified-*` to notice stalled streams, to choose whether and when to retry, and to show usage limits. The `x-should-retry` header keeps the upstream's value untouched: `true` marks a response retryable, `false` marks it not retryable, and Claude Code weighs it as one input in the retry decision. Error response bodies also travel back unmodified, since Claude Code's capability-rejection recovery matches on the upstream's error wording.